**Worked example: signing out an owner in a Claude Enterprise organization**

An administrator of a Claude Enterprise organization wants to sign one member out using the Claude platform's beta organization Users API.

*Step 1.* The administrator calls List Users to list the organization's members, then Get User to retrieve the one member by user ID.

```
GET /v1/organizations/users
GET /v1/organizations/users/{user_id}
```

*Step 2.* Next comes the request to the Sign Out User endpoint.

```
POST /v1/organizations/users/{user_id}/sign_out
```

*Step 3.* The request fails with HTTP 403. Like every sign-out error in this API, the error has a `details` object containing an `error_code` string. Here the object is of type `BetaCannotSignOutOwnerErrorDetails`, and it holds this field:

```json
{
  "error_code": "cannot_sign_out_owner"
}
```

This code means that the member is an owner or has owner permissions and that the API key or token used cannot sign them out.

*Step 4.* In a Claude Enterprise organization, an API key with the `write:members` scope can sign out such a member. The administrator repeats the request from step 2 with a key that has this scope, and the sign-out succeeds.

*Result.* The member's sign-in sessions have ended and their trusted devices have been removed. This holds wherever the member uses Claude, so other organizations and individual plans are affected too. The OAuth tokens issued to the member for this organization have also ended, which means that an app such as Claude Code must sign in again.